A permissions review of an Enterprise Frontier Safeguards (EFS) customer-held Amazon S3 bucket may turn up grants with no matching Anthropic activity. Some were placed in the CloudFormation template ahead of need: at the time of writing Anthropic made no use of them, and having them in place spares the customer an update to the stack if that changes. Examples on the verify role are `ReadInventoryManifests` and `ListInventoryReports`. On the maintenance role, the bucket-level `s3:ListBucketMultipartUploads` permission is one, under the Sid `ListUnfinishedMultipartUploads`.